# Rollout note: Claude's GitHub integration with Enterprise Managed Users

This note is for organizations that use GitHub Enterprise Cloud with Enterprise Managed Users (EMU) and want developers to add repositories to Claude chats and projects.

**For developers.** Claude redirects you to GitHub to authenticate if you aren't authenticated already, and the integration is unavailable until you finish. In an EMU organization, make the connection while signed in with your managed account and while your single sign-on (SSO) session is active.

**For organization owners.** The Claude app can be inspected in the GitHub organization under Settings > Third-party Access > GitHub Apps. An owner can confirm there that the app has access to the repositories developers need and that it has no pending permission requests.

**For whoever answers support questions.** When private repositories from an organization that requires SSO don't show up, avoid advising people to disconnect and reconnect GitHub in Claude settings. That won't help, because a new connection does not automatically authorize such an organization. The user still has to authorize the Claude app for it at github.com/settings/applications, under **Organization access** in the **Claude** entry.

| Role | Action | Location |
|---|---|---|
| Developer | Connect with the managed account and an active SSO session | GitHub authentication, reached from Claude |
| Organization owner | Check repository access and pending permission requests | Settings > Third-party Access > GitHub Apps |
| User missing an SSO organization's repositories | Authorize the Claude app | github.com/settings/applications |